Lucía's scheduling server for a dance studio reads the user name out of each incoming token and trusts it. She needs to know that a token is genuine, unexpired and meant for her server.

In the `verify_token` method of a Model Context Protocol (MCP) Python SDK server, PyJWT's `jwt.decode` checks the signature, issuer, audience and lifetime in one call:

```python
claims = jwt.decode(
    token,
    signing_key,
    algorithms=["RS256"],
    issuer=ISSUER,
    audience=MCP_SERVER_URL,
    leeway=30,
    options={"require": ["exp"]},
)
```

`signing_key` comes from the `PyJWKClient`, `ISSUER` is the authorization server's exact issuer value, and `MCP_SERVER_URL` is the server's URL. Lucía changes `audience` if her authorization server puts its own identifier in `aud`. She changes `RS256` if it signs with another algorithm, and in Python the published keys must then have an `alg` value.